**Tracing a Claude charge on a Google Cloud bill**

Someone reviewing a Google Cloud bill can find charges there for both Claude offerings, so the bill's existence doesn't identify which one the project uses. The way the usage is billed does. Claude billed as Agent Platform usage comes from Claude Models on Google Cloud (Google managed). Claude billed via Google Cloud Marketplace comes from Claude Models on Google Cloud (Anthropic managed).